An orchard cooperative's scheduled agent run compiles a weekly harvest report and, as its last step, posts it to the growers' channel. A teammate argues that posting touches an outside system, so the run should drop its quality criteria and start from an ordinary message.

Claude Managed Agents (beta) treats this case the other way. Sessions or scheduled runs whose work is changing outside records, like filing or closing tickets, do start with `user.message`. A run that produces an artifact such as a report, a dataset or a PR keeps an outcome, even if it then emails or posts that artifact.

An outcome is the graded kickoff: a `user.define_outcome` event with the task in `description` and a required `rubric` that a separate grader scores on each iteration. The harvest run should keep it, with criteria describing the report's contents. The final post does not change the choice.